**Worked example: tracing Claude Code spend on an API-key account**

A developer uses Claude Code with an API key, runs several `/loop` tasks and finds the cost higher than expected. Four changes from Claude Code 2.1.243 (August 25, 2026) apply.

*Step 1: look at the loops.* The developer opens `/usage`. That release added a Loops breakdown to it, with four figures for each loop: run count, total tokens, tokens per run and last run. A runaway loop stands out through its run count, and a chatty one through its tokens per run.

*Step 2: check the list price.* The session runs on Sonnet 5. In 2.1.243 the `/model` picker and the bundled `claude-api` skill were updated to present Sonnet 5's $2/$10 per Mtok (million tokens) pricing as the standard list price, where it had been shown as a limited-time promo.

*Step 3: ask whether list price is the right basis.* The developer's organization has contracted rates. The `modelPricing` managed setting, new in the same version, addresses this case. Once it is set, the organization's per-model rates and discount multiplier replace list price in three places: `/cost`, the status line and telemetry cost figures.

*Step 4: review cache lifetimes.* A TTL (time to live) is how long the prompt cache is kept. Version 2.1.243 introduced two settings, `promptCacheTtl` and `subagentPromptCacheTtl`, for API-key and cloud-provider users. They let the main conversation keep a 1-hour prompt cache while subagents remain at 5 minutes. Because this developer authenticates with an API key, the two settings apply to the account.